Notifying a user only once per idle session takes a guard in the handler, because Anthropic may deliver one Claude Managed Agents webhook event to an endpoint several times. The guard needs a value that stays constant across attempts. The `webhook-timestamp` header does not qualify, since it is re-stamped each time. The payload envelope (shortened here) has the right one at its top level:

```json
{
  "type": "event",
  "id": "whe_9d5c1f7e...",
  "created_at": "2026-03-18T14:05:22Z"
}
```

Store that `id` after first sight and skip repeats. It is `event.id` on the parsed event, and the `webhook-id` header repeats it.